**Q: With the TRES Finance tres-rollup-rules skill, I assume Claude just creates the rollup rules once they pass validation. Is that how it works?**

No. The tres-rollup-rules skill, part of the TRES Finance plugin for Claude Code, has a separate User Review step (Step 4) between proposing rules and creating them. A rollup rule consolidates repetitive sub-transactions into one entry per interval. After showing the proposals, Claude is told to offer four options: approve all the proposed rules, approve specific rules by number, provide feedback so that Claude re-analyzes, or cancel so that no rules are created.

Claude is to wait for your response before proceeding. The skill's instruction is direct: "Never create a rule without explicit confirmation."